**The alternative that SEP-2663 passed over**

SEP-2663, the MCP Tasks Extension proposal created 2026-04-27, adopted unsolicited tasks, where the server decides per request whether to return an asynchronous task handle to a client that has declared the extension. It chose this over an alternative proposal that handled immediate results individually. Under the alternative, servers could return a regular result to a task-augmented request if tasks were supported and the client supported immediate task results. That option implied no breaking changes to the initial tasks specification. SEP-2663 is a Final, historical record, and the current specification is authoritative.